The Circuit Diagram Maker plugin for Claude, which draws circuit diagrams from a user's description, lists two items under "What's included". The first is Pagespool for Schemdraw, and the listing notes that it connects to api.pagespool.com. The second is named circuit-diagram-maker, written in lowercase with hyphens, and is meant for requests to draw a circuit diagram, schematic or wiring diagram.